A customer-held bucket for Enterprise Frontier Safeguards (EFS) splits the work between the customer and the company that offers Claude to it. The company registers the Amazon S3 bucket and is the party that presses "Test setup". Wherever the Terraform setup would point to the Claude Console or to Anthropic, the customer turns to the company. Ahead of the apply, the customer hands over its AWS account ID, the bucket's name and the AWS region, and afterwards it reports that the apply is done.